Planning how to collaborate with AI and what data to share comes first, in "Lay the groundwork". A learner then moves through "Give AI the context and goals it needs", "Build good habits for working with AI", "Learn to work agentically" and "Find the edge of Claude's evolving capabilities", and finishes with "Set benchmarks for the progress that matters to you". These six sections form the Claude Academy beta course AI Fluency for Scientists.